An engineering lead named Tomás notices that his team's decisions are scattered. Some happen in chat threads, some on calls, and some while a developer is working through code. He wants to know how a company could gather all of this so that Claude can read it.

"Claude & the self-driving company," a session from Code w/ Claude 2026, describes one answer: keep a single append-only log of all unstructured company activity. Append-only means that new entries are added while earlier ones stay as they were. The kinds of activity the session names are coding sessions, Slack and calls, which match the places where Tomás's decisions are spread. The log serves the session's stated aim of making company operations fully legible to Claude. Following this approach, Tomás would record all three kinds of activity in one log.